A teaching assistant preparing a workshop tries to launch the machine that will pick up agent sessions, and the launch script stops with a complaint about a missing credential. In the self-hosted sandbox demos of anthropics/claude-quickstarts, `start.sh` prints `set ANTHROPIC_ENVIRONMENT_KEY` when the environment key is neither in `.env` (uncommented) nor exported in that shell.

The environment key is what the host uses to poll the environment for work. She has to mint it herself in the Console, under Environments, then the environment that `ant apply` created, then Keys. Next she runs:

```
cp .env.example .env
```

and adds this line to `.env`, with her key as the value:

```
ANTHROPIC_ENVIRONMENT_KEY=...
```

The example line in the file is commented out, and a commented line doesn't count. Exporting the variable in the shell that runs `start.sh` also works.